Back in May 2024, the operations manager of a small architecture firm noticed that several colleagues were each trying Claude on their own for proposals and meeting notes. He wanted the firm to get more done and wondered whether Anthropic offered something aimed at a company instead of an individual.

The Team plan was the offering to look at. In its Help Center article on the Consumer Terms of Service update effective May 1, 2024, Anthropic described the Team plan as new and directed it at businesses looking to boost their productivity by collaborating with Claude. The same article named Claude Pro as an example of Anthropic's consumer services, which gave the manager a way to tell the two apart: Claude Pro appeared as a consumer subscription, while the Team plan was presented for businesses. For his firm's goal, he would ask about the Team plan by name.